A company may want its documents in brand formatting, its reports and notes shaped by house templates, or its own analytical procedures followed. A single developer may want a personal document template, a specialized data pipeline, or consistent habits for generating and deploying code. On the Claude API, both sets of needs suit the same feature, which packages instructions, scripts and resources into organized folders: Agent Skills.